Go developers used to writing `x, err :=` will find that the pattern does not fit when listing agent versions in Claude Managed Agents (beta). Only an iterator comes back from `client.Beta.Agents.Versions.ListAutoPaging` in the Anthropic Go SDK, so there is nothing to test at the call itself. A program that omits the later check has no way to notice that the listing failed. Once `iter.Next()` stops the loop, the error is read from `iter.Err()`.

```go
count := 0
iter := client.Beta.Agents.Versions.ListAutoPaging(ctx, agent.ID, anthropic.BetaAgentVersionListParams{})
for iter.Next() {
    count++
}
if err := iter.Err(); err != nil {
    panic(err)
}
```